A Managed Agents agent on Amazon Bedrock can exclude chosen tools' results as sources of URLs for `web_fetch`. That exclusion list needs at least 1 and at most 128 entries, with no name repeated. Excluding nothing is expressed with "all", because an empty list is rejected. The Anthropic Terraform provider reports these excluded tools through its `anthropic_beta_bedrock_agent` data source, in the read-only `tools` attribute of the `except` block under `server_tool_results`:

```text
tools.agent_toolset_20260401.configs.web_fetch.url_sources.server_tool_results.except.tools
```